Hoping to double its throughput, a shipping-software vendor splits its Claude Tag automation across two API keys. The `429 Too Many Requests` responses continue at the same pace.

Extra keys add nothing, because the Claude Tag API (beta, Claude Enterprise organizations only) counts per organization, and every key draws on the same two budgets. Each permits a burst and then refills steadily:

| Budget | Covers | Burst | Refill |
| --- | --- | --- | --- |
| Reads | Every `GET` | 120 | 2 per second |
| Changes | Every `POST` and `DELETE` | 60 | 1 per second |

Hitting either limit returns `429`. The budgets stand apart from the organization's other Admin API limits, so that traffic isn't the cause. The vendor should pace all its workers together, keeping sustained writes near one per second and sustained reads near two.